Speakers of English, Spanish, Portuguese, French, Italian, German, Dutch, Danish, Norwegian, Swedish, Polish, Czech, Russian, Ukrainian, Greek, Turkish, Hebrew, Amharic, Swahili, Hindi, Thai, Indonesian, Japanese, Korean, or Chinese (Simplified) can say their ideas aloud to Claude on a shared board. The browser's language determines which of these languages dictation uses in Claude Whiteboards, which is in beta.